# Questions from admins accepting the Claude API's standard BAA

HIPAA readiness allows eligible Claude API features to process protected health information (PHI) under a Business Associate Agreement (BAA). Eligible organizations accept Anthropic's standard BAA from the **HIPAA compliance** card on the Claude Console's Data privacy page.

**Who can accept the agreement?**
The person accepting does so as an authorized legal representative of the organization.

**Why is the next step unavailable?**
The flow is sequential. You download the Business Associate Agreement and the HIPAA Implementation Guide, then accept, and each step opens only when the document before it has been downloaded.

**Which version of the BAA are we enabling under?**
Your enablement is bound to the exact BAA version that you downloaded.

**The Enable button is disabled. Whom do I ask?**
As an organization admin, contact Anthropic support or your account team.

**I'm an admin and the card is missing. Is that the same contact?**
No. If your company confirmed that this organization doesn't process PHI, the card is hidden deliberately and PHI workloads need a separate organization. For any other cause, reach out to the Anthropic sales team, and Anthropic will execute the BAA and turn on HIPAA readiness.

**Can I include a patient's record in a support ticket to show a problem?**
Leave it out. Support tickets are among the fields that the BAA does not expect to contain PHI. The others are billing data, workspace names, and user information such as name, email, and phone number.

**We enabled this in the Console, so may we process PHI there?**
No. Enablement from Console settings is supported, while processing PHI through the Console interface is not covered.